Claude Code managed settings are one place where an administrator can set `sandbox.autoAllowBashIfSandboxed` to `true`, so that most sandboxed shell commands in Claude Desktop Code sessions run without an approval prompt. This route needs a check first. Managed settings for Claude Code can replace the sandbox that Claude Desktop supplies, which is the network sandbox produced by `allowedEgressHosts` and the filesystem sandbox produced by `allowedWorkspaceFolders`. The administrator should review how those settings interact with Claude Desktop before making the change.